**SEP-1613's rationale for 2020-12**

SEP-1613 (created 2025-10-06) gave four reasons for making JSON Schema 2020-12 the default dialect in the Model Context Protocol (MCP). It aligned with the ecosystem, since the Python SDK (via Pydantic) and the Go SDK preferred or used 2020-12. It offered better validation capabilities and composition support. Multiple maintainers and community members had advocated for it over draft-07 in the PR #655 discussion. It was also the stable version of JSON Schema as of 2025.